**Matching HTTP statuses to Delete External Storage error codes**

A client that deletes External Storage through the Claude API's beta endpoint, `DELETE /v1/organizations/external_storage/{external_storage_id}`, can meet four endpoint-specific error codes spread over two statuses. Status 400 covers `external_storage_in_use` and `external_storage_in_workspace_policy`, and it also covers a third code, `invalid_storage_arn`. Only one specific code uses status 403, and that is `sandbox_egress_restricted`. General HTTP errors of the Claude API remain possible too.